In a language-tutoring app, a learner reports an odd answer. The Claude API call succeeded, so no exception was raised, and the developer has nothing to identify that request when asking support about it.

Successful calls have a request ID too, a unique identifier read from the response. The Python and TypeScript SDKs expose it on top-level response objects as `_request_id`. In Python:

```python
client = anthropic.Anthropic()

message = client.messages.create(
    model="claude-sonnet-5",
    max_tokens=1024,
    messages=[{"role": "user", "content": "Hello, Claude"}],
)
print(f"Request ID: {message._request_id}")
```

The Rust SDK also puts it on top-level response objects, as `request_id()`. The C#, Go, Java, and PHP SDKs expose the ID through their raw-response accessors, which give access to response headers. The Ruby SDK exposes it through middleware. Storing the ID beside each answer lets the developer look it up when a report arrives.